By default, regenerating the report for a committed Claude app eval starts with running a `/claude-api` command so that the claude-api skill extracts its builder. A user who wants the repo to stand alone can remove that step. One dependency-free file of 15 KB goes into the eval directory that was committed after `/claude-api build-eval`, and the eval is then fully self-contained. The file to copy is `shared/evals/report/build-report-lite.mjs`.